Two features are planned for a code review product. One lets Claude call tools on an issue tracker's hosted Model Context Protocol (MCP) server. The other reads project files through a server process running on the developer's laptop over stdio. The team assumed one integration would cover both.

Claude Platform offers a different path for each. The hosted tracker is remote, reachable by URL, and needed only for its tools, so the `mcp_servers` parameter of the Messages API fits. That parameter belongs to the MCP connector, which is in beta and needs no separate MCP client.

The laptop server calls for the Anthropic SDK's client-side MCP helpers, which convert between MCP types and Claude API types while the app holds the connection. Those helpers are also the choice for MCP prompts, MCP resources, or more control over the connection.